A mobile developer writing type definitions for her app needs to model the small object that says which resource a file is scoped to. She wants the exact field names so that her parser matches. In the beta Files API of the Claude API, this object is `BetaFileScope`, and it has two fields:

```
BetaFileScope
  type: "session"
  id: string
```

The `type` field gives the type of scope, and its value is `"session"`. The `id` field is a string holding the ID of the scoping resource, such as the session ID. The two are read together: `type` says what kind of resource defines the scope, and `id` says which one. She declares `type` as the literal `"session"` and `id` as a string, noting that `id` refers to the scoping resource rather than to the file.